**Which MCP clients can give up after a scope error**

Whether an MCP client is expected to seek more scopes after an error such as `insufficient_scope` depends on whom it represents. If it works on behalf of a user, the Model Context Protocol authorization specification (2026-07-28, for HTTP-based transports) says it SHOULD try the step-up authorization flow and request a broader access token. If it represents only itself, it MAY try that flow or stop the request right away. Clients in this second group are the `client_credentials` clients.